No more than 1.7 percent of questions are dropped from any one of Anthropic's published per-language scores for Claude. A question is dropped if a safety classifier blocked it or if it received no answer. Every score was also produced under the same settings, namely adaptive thinking at `max` effort. These conditions apply to the Global-MMLU results, a multilingual benchmark, reported for Claude Fable 5.2, Claude Opus 5.6, Claude Sonnet 5.6 and Claude Haiku 5.5.